One turn can answer several merged user messages, and a single identifier cannot name them all. The Claude Agent SDK for TypeScript addressed this in release 0.3.259 by putting a list of all the user messages a turn answered on the first reply frame and on the result. A host that shows each sent message separately can use the list to connect the shared reply to every one of them. The list is called `user_message_uuids`, and it sits next to the older `user_message_uuid` field.